Even a fact established by concession or stipulation still needs a citation in a statement of facts. If it was stipulated, the draft points to the stipulation document; if it was conceded at a hearing, the draft points to the transcript. The phrase "or conceded" cannot stand in for either. More broadly, each fact must trace to an exhibit, a docket entry, or a page and line reference. This record-citation rule is part of brief-section-drafter, a skill in the litigation-legal plugin of Anthropic's claude-for-legal repository.